**`$.tool.register` in Claude Code mods**

`$.tool.register` adds a tool that Claude can call, and a Claude Code mod invokes it in the `session.start` hook. It takes a `name`, a `description` and an `inputSchema`. Claude reads the `description` and decides from it when to call the tool. The `inputSchema` is a JSON Schema for the arguments that Claude has to send. This JavaScript registration defines a ticket lookup with one required string, `id`:

```javascript
on('session.start', async ($, e, next) => {
  await $.tool.register({
    name: 'ticket',
    description: 'Look up a ticket by its id and return its title and status',
    inputSchema: { type: 'object', properties: { id: { type: 'string' } }, required: ['id'] },
  })
  return next(e)
})
```